`/autocompact` with a size can save an auto-compact window (the compaction threshold) for Claude Code cloud sessions. Run it in a terminal, VS Code, Desktop app or claude.ai/code session while signed in with a claude.ai subscription, and Claude Code stores the size on the account for the current model. Two conditions apply everywhere: the command runs outside a project thread, and `CLAUDE_CODE_AUTO_COMPACT_WINDOW` is unset in that session. The terminal and VS Code additionally require v2.1.340 or later with feature-flag fetching turned on.